A developer writing an interactive fiction game resends the full story to Claude on each player move and wants to stop reprocessing chapters that have already been played.

Prompt caching handles this with one habit: set `cache_control` on the final block of every Messages API request. Earlier story content never changes, so the lookback (a backward search of up to 20 positions for a previously written entry) finds the last turn's write. The approach holds provided each turn adds fewer than 20 blocks.

Suppose the opening request has 10 blocks with its breakpoint on block 10. Nothing is cached yet, so an entry is written there. The next request has 15 blocks and marks block 15. No entry exists at 15, so the system walks back and hits at block 10. Only blocks 11 through 15 are processed fresh, and a new entry is stored at block 15 for the following move.